Dmitri, a mobile developer, is sketching an alternative interface for a sample agent chat backend. His screen must know when the link is up, fill in earlier conversation, and display the reply when it arrives.

The server of the Simple Chat App demo, in anthropics/claude-agent-sdk-demos, sends a separate WebSocket message for each of those needs:

```
{ type: "connected" }
{ type: "history", messages: [...] }
{ type: "assistant_message", content: string }
```

A `connected` message means the connection is established, and it has no field besides `type`. A `history` message delivers the chat history in its `messages` array. An `assistant_message` carries the AI response as a string in `content`.

Because every message names itself in `type`, Dmitri's handler can branch on that field: mark the link as ready, render the history, or append the response. The endpoint is `ws://localhost:3001/ws`.